While reading the morning updates, an associate on an in-house team sees that a competitor has been fined by a regulator. She is unsure whether to file it away or take it to her boss. The compliance-check skill in Anthropic's Legal Productivity Plugin gives five criteria for escalating a regulatory development to senior counsel or leadership. Escalate when a new regulation or guidance directly affects the organization's core business activities; when an enforcement action in the organization's sector signals heightened regulatory scrutiny; when an approaching compliance deadline requires organizational changes; when a data transfer mechanism the organization relies on is challenged or invalidated; or when a regulatory authority initiates an inquiry or investigation involving the organization. The competitor's fine falls under the second criterion if it signals heightened scrutiny of her sector.